**Our plugin submission to Anthropic's directory got rejected. I pushed a fix yesterday and nothing happened. Shouldn't it pick up the commit by itself?**

Not after a rejection. Once a submission is rejected, Anthropic's directory stops scanning it, so new commits go unnoticed until you resubmit. In the developer portal at claude.ai/directory/manage, open the plugin and work through these steps:

1. On the **Review** tab, read anything the reviewer listed under **Requested changes**.
2. Update the plugin and push the fix.
3. Back on the **Review** tab, select **Resubmit for review**.

Resubmitting reruns every check, not just the one that failed. You've already pushed, so confirm that your fix covers the requested changes and then resubmit.